Three colleagues call Claude Code from the terminal and want different things back. One reads the answer on screen, one feeds it to a script that also needs the session ID, and one builds a display that updates while the work happens.

The `--output-format` flag of `claude -p`, Claude Code's non-interactive mode, takes three values that cover these needs:

* `text` is the default and gives plain text, which suits the reader.
* `json` gives structured JSON with the result, session ID and metadata, which suits the script. The text answer is in the `result` field.
* `stream-json` gives newline-delimited JSON for real-time streaming, which suits the live display.

The script author would run:

```bash
claude -p "Summarize this project" --output-format json
```

The reader can leave the flag off altogether.